Diff review playgrounds are interactive HTML files built from the diff review template of the playground skill in anthropics/claude-plugins-official. They display git diffs with syntax highlighting. A user clicks a line to add a comment to it, and the comments written this way become part of the prompt that the playground generates for code review feedback.